Allowing a sandbox to reach a host in self-hosted Claude Managed Agents gives that same access to every command an agent runs there. You run these sandboxes, along with the server and its database, and the agent's shell and file tools execute inside them. The programs that take work from the server and carry out those tools are called workers.